From a shell, seeing a service account's workspaces takes one curl request with two headers, a version header and a bearer token. Put an OAuth access token with the `org:admin` scope in `$ANTHROPIC_API_KEY`, since an Admin API key would be refused, and set `$SERVICE_ACCOUNT_ID` to the account's ID:

```bash
curl https://api.anthropic.com/v1/organizations/service_accounts/$SERVICE_ACCOUNT_ID/workspaces \
    -H 'anthropic-version: 2026-10-21' \
    -H "Authorization: Bearer $ANTHROPIC_API_KEY"
```

This command calls the Claude API's beta List Workspaces For Service Account endpoint.